The Claude for Manufacturing plugin has four supported connectors, which it works with once they are connected: Microsoft 365, Oracle NetSuite, Infor M3 and Autodesk Fusion. Of these, Autodesk Fusion alone is declared in the plugin's `.mcp.json` file. Every other system listed in the plugin's known-systems registry, the table in `known-systems.md` that assigns access tiers to plant software, is handled as an engagement for the `custom-connector` skill rather than as a supported connector.